**Q: I administer Claude for our company. Is there a way to roll out our approved workflows to everyone, or must each employee upload the same skill themselves?**

Individual uploads aren't necessary on Team and Enterprise plans. On those plans, organization Owners can provision skills, which are folders of instructions, scripts, and resources that Claude loads for specialized tasks, for all users at once.

A provisioned skill appears automatically in every team member's skills list, and it can be set as enabled or disabled by default. This lets an organization distribute approved workflows consistently, keep teams on standardized procedures and best practices, and deploy new capabilities without setup by each user. Provisioning belongs to the Owner role, so check that you hold it.